Tomasz leads a small team building a Windows client for a language school. The team has not settled whether to keep Zoom's ready-made meeting window or design its own screens, and he worries that the choice could cost them small-group conversation practice.

The breakout rooms guide in the partner-built Zoom plugin, found in Anthropic's knowledge-work-plugins GitHub repository, addresses this at its very start. According to the guide, breakout room functionality in the Zoom Windows Meeting SDK "works with **both Default UI and Custom UI**."

By the guide's account, then, breakout rooms are available to Tomasz's team under either interface mode. They can make the interface decision on other grounds and move on to the guide's first step, which is implementing `IMeetingBOControllerEvent` to receive role assignment callbacks.